**Q: Some of my cases haven't been touched in the log for weeks. Will the litigation-legal briefing warn me that the information may be old?**

It is written to do so once a matter passes 30 days. In Anthropic's claude-for-legal repository, the `matter-briefing` skill looks at the matter's `last_updated` value. If that date is more than 30 days old, the skill tells Claude to do two things: flag the briefing as stale at the top, and suggest running the update command after the meeting to capture whatever is discussed:

```
/litigation-legal:matter-update [slug]
```

Here `[slug]` is the matter's identifier. In the briefing header, the warning appears as "⚠️ STALE" beside the last-updated date.